Vertical integrators and platform builders are two of the strategic acquirer categories in the buyer-list skill, which ships in the Investment Banking plugin of Anthropic's anthropics/financial-services repository. A vertical integrator is a customer or supplier of the target company that could integrate vertically, for supply chain control, margin capture or strategic lock-in. A platform builder is a large company building a platform in the space through M&A, whose rationale is a tuck-in acquisition or filling a capability gap.